Two features are queued for a wedding-planning assistant built on the Claude API. One trims bulky vendor search results before Claude reads them. The other makes the couple confirm before a deposit is paid. The developer wonders whether either means giving up the SDK's automatic loop.

Only the second does. The tool runner (beta) covers result modification and error interception: `generate_tool_call_response()` or `generateToolResponse()` exposes a tool result before it returns to Claude, and the result can be changed, handled or used to stop early. Trimming vendor results fits there.

The deposit confirmation is human-in-the-loop approval, one of three needs for which a manual agentic loop is recommended. The other two are custom logging and conditional execution. In a manual loop the developer's code sends each request and decides whether to run a tool. Staying on the runner is possible by gating inside the payment function and returning a "user declined" result.